Per-message effort works through a per-message `output_config` and is accepted by Claude Fable 5.2, Claude Mythos 5.2 and Claude Opus 5.6. It lets an application change the effort level, Claude Platform's setting for how many tokens the model spends, in the middle of a conversation, and it preserves the prompt cache while doing so. The capability is limited to supported platforms, so check that yours is one of them before relying on it.